**If I pause Claude's memory for a couple of weeks, do I lose what it already knows? And will it catch up on those chats once I switch it back on?**

No to both. Pause memory is one of the options you see when you click the Generate memory from chats toggle in Settings > Your Claude (Settings > Memory in the older layout). While memory is paused, Claude keeps what it has, including sensitive topics if you have that turned on, but it doesn't use memory or make new memories.

Conversations you hold during the pause aren't added afterwards. Also note what comes back when you resume: unpausing turns on both your memory and sensitive topics memory.